**Failed prefix check on thinking blocks: always an exception I can catch?**

No, the result depends on the model. The prefix check verifies that `system`, `tools`, and earlier messages are unchanged since Claude produced a thinking block. Unless you choose a behavior with `prefix_mismatch_behavior`, Claude Fable 5.2, Mythos 5.2, Mythos 5.1, Opus 5.6, and Sonnet 5.6 return a 400 error. On Claude Fable 5.1, Opus 5.5, Sonnet 5.5, and Haiku 5.5 the 400 is only possible: with no error, the failing blocks reach the model as input, you're billed for them, and Claude works from reasoning about content that has changed. Message Batches API items that leave the parameter unset get no error, and the API can drop the failing blocks. Write code that handles both the 400 and the silent case.